To swap the plugins in an Access bundle by API, or to look up which GitHub repositories the bundle holds, a Claude Enterprise organization gained beta endpoints on December 3, 2026. Both lists could be read and replaced. The endpoints are part of the Claude Tag API, and the beta header that went with them was `experimental-claude-tag-2026-10-21`. The date inside the header value is earlier than the date of the release.